**What to try first for a complex schema**

Even a complex schema is something newer Claude models can match reliably once they are told to, particularly when the calling code retries. So a developer whose JSON or YAML used to depend on a prefill (the start of an assistant message, written for Claude to continue) should begin by simply asking Claude to conform to the output structure. Claude 4.6 and later models and Claude Mythos Preview reject last-turn prefill with a 400 error, which makes direct format instructions, ideally paired with retries, the starting point for that migration.